A physician opens an appointment facing a patient with years of records, a stack of lab results and months of symptoms recalled from memory, and there is far more than she can absorb in one visit. Juno, an AI health assistant for people with chronic illness, aims at this bottleneck. As described in Anthropic's customer case study, Juno wants to shorten the path to diagnosis by structuring a long medical history, lab results and daily conversation into something a doctor can read in a page. Users upload their history, records, diagnoses and medications, and a Gmail connection lets them import test results and referral letters. They talk to Juno's Claude-based agents by voice or text, while Claude Haiku extracts symptoms and patterns from each transcript.